A new hire at a freight-tracking startup is asked to describe the company's Claude agent setup in code. Before writing anything, she wants to know what has to be on her laptop and what her company's account must allow.

For the Anthropic Terraform provider, which is in beta and manages Claude Platform resources as code, the checklist has three items:

* Terraform at version 1.11 or later.
* The `ant` CLI, the command-line tool she signs in with.
* An organization with access to Claude Managed Agents, if the configuration includes Managed Agents resources.

The first two items apply to any use of the provider. The third is conditional. Because her freight-tracking configuration will contain an agent (`anthropic_beta_agent`) and an environment (`anthropic_beta_environment`), it applies to her. If her laptop still has a Terraform release older than 1.11, she upgrades it first.